An auditor reviewing a client's crypto holdings wants to know which tokens disagree with outside data, and in what way. Some of the funds sit in DeFi protocols, and she wants those examined too.

The `tres-asset-balance-validation` skill, part of the TRES Finance plugin for Claude Code, works at that level of detail. For each EVM wallet, it compares per-asset token amounts in TRES Finance with DeBank's data. The comparison includes the underlying tokens of DeFi positions. The skill flags six kinds of result: matches, minor differences, major discrepancies, missing assets, untracked tokens and unmatched positions. These findings go into a discrepancy report, delivered as an interactive HTML file and a PDF. Wallets that are not EVM-compatible fall outside the comparison.